**Keep a log of customer-paid requests**

A platform that bills some Claude requests to a customer and pays for others itself needs to track that split on its own side. Anthropic's usage reporting for a customer counts all of that customer's requests together, regardless of who paid. A request is customer-paid when it carries the customer's profile ID, the billing beta header, and `billing_policy` with `bill_to` set to `user_profile`. The all-inclusive reporting applies to both linked billing (beta) views: the Claude Console's User profiles page and the beta Usage and Cost Analytics API.